A restaurant booking assistant takes whatever JSON or tool call appears in a response and acts on it immediately. Its developer is moving to Claude Opus 5.6 and wants to be sure that a malformed reply never creates a reservation.

The safeguard is to look at the stop reason, the value that says why a response ended, before touching the content. This applies to structured outputs (replies shaped by a JSON schema) and strict tool use (tools marked `strict: true`) on Claude Opus 5.6. Three values matter:

- At `end_turn`, the JSON output can be used. No other stop reason qualifies.
- At `tool_use`, the tool calls can be run. They should not run at any other stop reason.
- At `schema_enforcement_failed`, the response didn't match the schema. The assistant discards it and retries, with a limit on the number of attempts.

On Amazon Bedrock, a mismatch arrives as an error instead of that third stop reason.